**Routing Claude's memory requests in your application**

When Claude asks to look at, write, edit, extend, remove or move a memory file, the application must work out which operation is meant and answer with a string result. The tool input's `command` field carries that choice, as in this Python fragment:

```python
cmd = tool_input.get("command")
if cmd == "delete":
    return self._delete(tool_input["path"])
if cmd == "rename":
    return self._rename(tool_input["old_path"], tool_input["new_path"])
```

Covering `view`, `create`, `str_replace`, `insert`, `delete` and `rename` in this way yields a complete backend for the Claude API's `memory_20250818` tool.